`systemPrompt` is the TypeScript Agent SDK option that configures the system prompt. Left `undefined`, it gives the session a minimal prompt. A string value becomes a custom prompt. The object `{ type: 'preset', preset: 'claude_code' }` selects Claude Code's system prompt, and in that preset form an `append` string extends the prompt with additional instructions of your own.

```typescript
import { query } from "@anthropic-ai/claude-agent-sdk";

const result = query({
  prompt: "Fix the failing test",
  options: {
    systemPrompt: {
      type: "preset",
      preset: "claude_code",
      append: "Explain each change in one sentence.",
    },
  },
});
```